A counterparty's reply in an active negotiation, a message from external counsel, or a flagged or urgent item in the legal team inbox can all surface in a morning summary from Anthropic's legal plugin. So can new contract or review requests, compliance questions or reports, and regulatory or legal update newsletters. These six categories are the email scan that the `/brief` skill (anthropics/knowledge-work-plugins) directs Claude to run in daily mode, and the scan happens only when email is connected.